Three follow-up offers is the ceiling after a growth report, and any offer the owner already turned down that session stays off the list. A funnel problem leads to `/grow-pipeline` ("fill my funnel"), actions about content or promotion lead to `content-strategy` ("what should I promote"), and a look at the finance side leads to `business-pulse` ("how's the business doing"). The offers follow a one-line summary of the finding. This closing pattern is what the growth-pulse skill in Anthropic's Small Business plugin prescribes for Claude.